Why does a model keep thinking after being told to "answer directly without deliberating"? If it is Claude Fable 5.2 running at `medium` effort or above, the instruction does not switch thinking off. The habit of writing such lines made sense for Claude Fable 5.1, which usually followed them. On the newer model they should come out of the prompt, and the setting to lower is the effort level, which governs how much the model thinks.